**Did Lotte Homeshopping's Moni handle 53 questions a day? And did it actually take load off staff?**

Yes, the figure is right, as an average. Anthropic's case study reports that Moni, Lotte Homeshopping's Claude-powered assistant for product partners, processed an average of 53 partner questions daily. The same case study reports an effect on the quality assurance (QA) team's workload: partner inquiries to QA staff fell by 30-40%. Both numbers concern questions from the partners whose products Lotte Homeshopping sells, and the reduction is given as a range of 30-40%, with no single figure.